During a planned outage of her firm's configuration server, an architect's IT lead expects staff to relaunch Claude Desktop and carry on with yesterday's credentials and connectors. That plan won't work.

With a bootstrap server (a self-hosted HTTPS endpoint that returns each user's settings), Claude Desktop holds the full response in memory and keeps only a small record for the next launch. That record contains no credentials, no MCP servers, and no other lists such as the folders the app may use. It doesn't store whether the Claude and Code tabs are available.

It holds no inference provider settings either, with two exceptions: a mark that the server named a different inference connection from the device's own, and a mark that the server named the Claude API as the provider.

An app that stays running keeps its in-memory response and retries, so she asks staff not to relaunch until the server is back.